`tres-tx-story`, a skill in the TRES Finance plugin for Claude Code, analyzes a blockchain transaction identified by its hash. Two things come out of the analysis. One is an animated SVG flow diagram that shows all the asset movements in the transaction, and the other is an explanation, written in plain language, of what happened.